**I run my tool when Claude asks for it, then print the tool's output straight to the user and stop. It feels like something is missing. Is it?**

Yes, you are doing one step out of three. With a user-defined tool on the Claude API, a `tool_use` block in the response is Claude's request to call the tool, and handling it properly goes like this:

1. Execute the tool, using the input Claude supplied in the block.
2. Send the output back to Claude in a `tool_result` message.
3. Continue the conversation.

Stopping after the first step means Claude never sees what the tool returned. For a `get_weather` call, run the lookup for the requested location, return the conditions as a `tool_result`, and make the next request.